**Questions and answers: where Claude connectors run and where to find them**

**Which Claude products support connectors?**
Connectors, which let Claude reach outside apps and services, work in Claude, Claude Desktop, Claude Code and the API. On the API, the route is the MCP Connector.

**Are web connectors and desktop extensions available in the same places?**
No. All users can use web connectors on Claude, Cowork, Claude Desktop and Claude Mobile for iOS and Android. Desktop extensions are offered to all users on Claude Desktop.

**How can I tell whether a connector can write data as well as read it?**
Open its page in the Connectors Directory. Each page describes the connector's use cases, read/write capabilities and availability. The directory can be browsed on Claude, Claude Desktop and Claude for iOS/Android.

**My service isn't listed. Is that the end of it?**
It isn't. You can add a custom connector or connect to any service that supports MCP.

**Can I install connectors from my phone?**
Yes, though mobile installation is in beta. Custom connectors are still primarily set up through Claude Desktop or the web.

**What does setup involve?**
Click the connector in the directory, review its description and capabilities, and click "Connect" or "Install." Then complete the authentication prompts and adjust any settings or permissions.

**What if I have no account with the service?**
When a connector shows **No account needed**, an account with that service can be created during the connection.

**Does Plaid follow the same rules as other connectors?**
Plaid is part of Personal Finance in Claude and has requirements and limits of its own.